A dashboard listing scheduled runs of several Claude Managed Agents deployments has to decide which result belongs to which start. Storing the run ID when `deployment_run.started` arrives solves this, because the same ID returns on `deployment_run.succeeded` or `deployment_run.failed`. In these beta webhooks the ID is found in `data.id`. Manual runs will be missing from a dashboard built only on these events, since they emit none of them.